Claude for Small Business is a Claude Cowork plugin from Anthropic, built alongside tools such as QuickBooks, PayPal, HubSpot, Canva and DocuSign, that connects Claude to the software owners already use. It is available on any plan. Anthropic's recommended way to begin, given in a September 10, 2026 article by Lina Ochman, is to install it and ask Claude to "help me get onboarded onto the small business plug-in."